"I set three limits, so why did this bid cost more than I planned?" The question comes from a developer whose construction-estimating tool has Claude assemble long project bids. She configured `max_tokens`, `server_timeout_minutes`, and `max_uses` on a server tool, and her code continues the work each time it pauses.

Continuing a paused turn this way is Resumable Messages, currently in beta, and one turn can span several requests. All three of her settings are scoped to a single request, so none of them bounds what the turn as a whole costs.

A cap for the whole turn takes a separate step. She can total `usage` across the requests and stop at her own limit, or, if she lets the SDK resume automatically, set its limit on resuming requests.